**Connecting to third-party MCP servers**

When the servers an application needs already exist and were written by third parties, the developer's remaining job under the Model Context Protocol (MCP) is to connect to them. The piece to build for that purpose is an MCP client. Its counterpart, the MCP server, is what a developer would write instead if the goal were to distribute a service to other developers.